Overriding agent configuration for a session is a Claude Managed Agents (beta) capability that covers five fields:

- `model`, the Claude model that powers the agent
- `system`, the system prompt
- `tools`, the tools available to the agent
- `mcp_servers`, the MCP servers that provide third-party capabilities
- `skills`, the Skills that supply domain-specific context

An override holds for that single session, and the stored agent isn't changed. A `model` override replaces the agent's `model` object in full, so the agent's own `effort` isn't carried over.